**What each `fallbacks` entry is checked against**

*On Claude Opus 5.6 I want `claude-opus-4-8` first and `claude-opus-5-5` second. Is the second entry judged by what Opus 4.8 allows? And what if our org lacks access to one of them?*

The Claude API checks every entry against the model that you originally requested, here Claude Opus 5.6. The entry that comes before it plays no part in the check. Opus 5.6 permits `claude-opus-5-5`, `claude-opus-5` and `claude-opus-4-8`, so both of your entries pass.

Access is the second condition. A model that you can't access is treated as not permitted, even when it appears among the requested model's permitted fallbacks. Confirm that you can reach both models before you put them in the list.